**"Cannot open include file 'json/json.h'" in a Zoom Meeting SDK Windows project**

This build error means the include path for the jsoncpp library is not configured. The Zoom plugin's Windows reference in Anthropic's knowledge-work-plugins repository says to first ensure that vcpkg, the C++ package manager, has installed jsoncpp:

```powershell
.\vcpkg install jsoncpp:x64-windows
```

Then add this folder to Additional Include Directories:

```
C:\vcpkg\packages\jsoncpp_x64-windows\include
```

As an alternative, set Project Properties → vcpkg → Use vcpkg manifest to Yes.